Dwell time and coverage are the two metrics that Anthropic tells security teams to instrument before anything else when they work on shortening incident response. The advice appears in the post "Preparing your security program for AI-accelerated offense." Anthropic gives two reasons for the priority: these are the metrics that AI automation has the greatest ability to move, and both matter most when exploit windows shorten.